Before building a report on how many artifacts an organization creates each day, a developer has to check which permissions the API key holds. A scope is a permission attached to a key, and the Claude API's beta Get Artifact Activity endpoint (`GET /v1/organizations/analytics/artifacts`) requires one in particular. The key used for that call must have the `read:analytics` scope.